# Decision guide: advisor or a single strong model in Claude Code?

Claude Code can run one main model alone, or it can pair that model with an advisor, a second and typically stronger model that Claude consults at key moments. Four questions settle the choice.

**What does Anthropic recommend?** The advisor is deprecated. Claude Code has been optimized to run without it, so the recommended path is to pick one strong model with the `/model` command.

**Does your platform offer it?** You need the Anthropic API, Claude Platform on AWS, or Claude Models on Google Cloud (Anthropic managed). The second and third also need Claude Code v2.1.300 or later. If you connect through Amazon Bedrock, Google Cloud's Agent Platform, or Microsoft Foundry, the advisor isn't an option.

**How long will it stay on?** For Claude subscriptions and Anthropic Console accounts, it turns off on January 5, 2027 UTC. Enterprise organizations billed through AWS Marketplace have until January 20, 2027 UTC. That later date also applies on Claude Platform on AWS and Claude Models on Google Cloud (Anthropic managed) with v2.1.353 or later.

**What shape is the task?**

* If the task is long, has many steps and is mostly routine, but succeeds or fails on its plan, the advisor fits. Large refactors and debugging a recurring error are examples.
* If you want the work independently checked before Claude declares it done, the advisor also fits.
* If the task is short and has little to plan, the advisor adds less, so switch the main model instead.
* If every turn needs the strongest model, make that model the main one.